**If a repo commits `sandbox.enabled: false`, the self-hosted runner blocks that session automatically, correct?**

Not by default. The Claude Code self-hosted runner (public beta, Team and Enterprise plans) has a guard that flags a session when the repository's committed settings try to grant read or write access outside that session's own workspace, set environment variables, or override the operator's sandbox or hooks posture, as `sandbox.enabled: false` or `disableAllHooks` would. What happens next depends on `--confine-repo-settings <mode>` (`SELF_HOSTED_RUNNER_CONFINE_REPO_SETTINGS`):

- `warn`, the default, logs the violation and still starts the session.
- `enforce` refuses the session.
- `off` disables the scan.

To get blocking, run with `--confine-repo-settings enforce`.